`talent-scan` is a command defined in the file `claude_agent_sdk/chief_of_staff_agent/.claude/commands/talent-scan.md` in Anthropic's GitHub repository `anthropics/claude-cookbooks`. It belongs to the chief of staff agent example, which sits in the repository's `claude_agent_sdk` folder of recipes for building agents with the Claude Agent SDK. The command states its own purpose in a single line: "Scan the talent market for specific roles and provide hiring recommendations."